The `daily-production-report` skill in Anthropic's Claude for Manufacturing plugin prices scrap and downtime in dollars for the morning report, and it says openly when it cannot. With no standard cost available, Claude reports scrap in units and says it could not be priced. With no downtime cost rate, Claude prices scrap only and states that downtime is unpriced.